**Choosing a review by where you are in the work**

While a change is still taking shape, a developer wants quick feedback. Just before a substantial change merges, the goal shifts to confidence that it's free of real bugs. Claude Code has a review for each moment. The iteration stage calls for `/code-review`, which runs in your session. The pre-merge stage calls for ultrareview, a cloud review in research preview that needs a claude.ai login and is started with `/code-review ultra`.